The value in a project tag filter must match the tag value's case, because values are case-sensitive in Claude Platform's Usage and Cost Analytics API (beta header `analytics-usage-cost-2026-08-24`). For a project tagged `Marketing`, a filter on `marketing` is a different value and can return no rows. When the case is already correct and the report is still empty, check that the organization has created the tag key.